Two pieces of a ferry-timetable service manage timed agent jobs: a Python worker that uses the Anthropic SDK and a tiny script that sends HTTP requests directly. The developer sees no special header in the Python code and assumes the script needs none either.

Scheduled deployments in Claude Managed Agents, which run an agent on a cron schedule, are a beta feature that requires the `managed-agents-2026-04-01` beta header. The Python worker looks bare because the SDK sets the header automatically for calls under `client.beta.deployments.*` and `client.beta.deployment_runs.*`. A raw HTTP call gets no such help, so the script must send it explicitly, as in these curl header flags:

```bash
  -H "x-api-key: $ANTHROPIC_API_KEY" \
  -H "anthropic-version: 2026-10-21" \
  -H "anthropic-beta: managed-agents-2026-04-01" \
  -H "content-type: application/json" \
```

The worker's code stays unchanged, and only the script needs the `anthropic-beta` line added.